**Vaults under `ant apply`**

`ant apply` in the Anthropic CLI manages a Managed Agents vault, the container for credentials, as a container only. The vault's file creates and renames it. Credentials are added separately, with `ant beta:vaults:credentials create` or an SDK, and the command never reads or diffs them. Removing a vault with `--prune` archives it, and archiving purges the secrets it held.